# Flashcards within the law-student plugin

In the law-student plugin of Anthropic's claude-for-legal repository, the flashcards skill (`/law-student:flashcards`) handles memorization and connects to three other skills: outline-builder, socratic-drill and bar-prep-questions.

The link to outline-builder supplies material. Once that skill has built or extended an outline, Claude is to offer to generate flashcards from the new content. The size of the resulting deck depends on what the material supports, since the flashcards skill forbids inventing cards to meet a count. A student whose material yields 8 confident cards receives 8. The skill reasons that a smaller deck beats one padded with guesses marked `[VERIFY]`, the tag for rules that still need checking.

The link to socratic-drill handles failure, and it has two distinct triggers. The first concerns misses: a card answered wrong two or more times is routed to `/law-student:socratic-drill` so the student can work through it verbally, on the view that flashcards cannot fix a concept that is not understood. The second arises in `--stats` mode, the progress snapshot. For each subject it reports the total number of cards, how they are spread across the buckets that track progress, how many are due today and how many were reviewed this week. Cards that have fallen back to the `new` bucket more than twice are highlighted there as stuck concepts worth the same verbal drilling.

The link to bar-prep-questions carries results forward. Bar prep subjects with poor flashcard stats are weighted higher in MBE drilling, so weak recall on a subject's cards gives that subject more weight there.